**Network access field in Claude Code cloud environments**

The **Network access** field in the environment dialog sets which outbound connections a Claude Code cloud session can make. It takes one of three levels. **None** gives no outbound access through the session's network. **Limited** allows any domains you list, plus the default allowlist of package registries, GitHub, and cloud SDKs while **Allow package managers** is checked. **Full** allows any domain. A few paths, such as the GitHub proxy, sit outside the allowlist and work at every level. Organizations with the unified HIPAA configuration applied follow separate rules for allowing domains.